Even a one-field tweak counts as a takeover in the TypeScript tool runner, the beta Claude SDK helper that normally appends each tool-call turn for you. Change `max_tokens` from within the loop, and that iteration's assistant message and tool result are discarded, with the following request built from the state you set. Use this deliberately, for example to resend a truncated turn, and read `runner.params` first if you need the current values. Two methods have this effect: `setMessagesParams()` and `pushMessages()`.